# Threat Model: Unintended Callers of the Claude API in an AWS Account

**Asset.** The asset is a federated Anthropic token, which an AWS workload obtains through Workload Identity Federation (WIF) by exchanging an OIDC identity token. The control point is the `match` block of the federation rule, which determines whose tokens qualify.

**Threat 1: an unrelated IAM role qualifies.** A rule for STS-issued tokens with `subject_prefix` set to `arn:aws:iam::123456789012:role/*` covers every role in that account. Any principal able to assume one of those roles can then get an Anthropic token.
*Mitigation:* name one role by its full ARN, `arn:aws:iam::<account>:role/<role-name>`, and leave off the trailing `*`.

**Threat 2: the prefix is misconfigured.** A mistake in `subject_prefix` removes the protection above.
*Mitigation:* add an independent check, a CEL `condition` that matches the `aws_account` field within the token's `https://sts.amazonaws.com/` claim.

**Threat 3: a neighboring service account on EKS qualifies.** For projected tokens, `subject_prefix` is tested against the Kubernetes `sub` claim. A trailing `*` makes it a prefix match, so `system:serviceaccount:inference:*` admits every service account in the `inference` namespace.
*Mitigation:* use the exact `system:serviceaccount:<namespace>:<name>` value with no `*` after `system:serviceaccount:`.
*Exception:* the namespace wildcard is acceptable only when all service accounts there should map to one Anthropic service account.

**Threat 4: a token meant for AWS is reused.** The default token from IAM roles for service accounts (IRSA) has the audience `sts.amazonaws.com` and exists for AWS API calls.
*Mitigation:* have the EKS rule check the Anthropic audience as well as the subject, and project a dedicated token that carries it:

```json
"match": {
  "subject_prefix": "system:serviceaccount:inference:inference-worker",
  "audience": "https://api.anthropic.com"
}
```